**Is there an official way to call Claude from a Java app, or do I hand-roll HTTP requests?**

You don't need to write the HTTP layer yourself. The Anthropic Java SDK gives applications written in Java access to the Claude API. Requests are created with the builder pattern: you start from `builder()`, chain a method for each setting, and finish with `build()`. A message request looks like this:

```java
MessageCreateParams params = MessageCreateParams.builder()
    .maxTokens(1024L)
    .addUserMessage("Hello, Claude")
    .model(Model.CLAUDE_OPUS_5_6)
    .build();
```

The SDK supports synchronous operations and asynchronous operations, so the same library covers both styles of calling Claude from Java.